**My understanding is that Claude Code can work with Linear projects through MCP. Correct?**

That's right. Anthropic's June 18, 2025 announcement of remote MCP support says you can integrate Claude Code with the Linear MCP server to work with the context of your active projects. The MCP server is what exposes Linear's information to Claude Code. Tom Moor, Head of Engineering at Linear, described it this way in the announcement: "Linear's MCP integration brings Linear projects and issues directly into Claude Code."